**Q: Our internal agent is kept in line by a carefully written prompt and a lot of scaffolding. That counts as a durable security control, surely?**

Anthropic Deputy CISO Jason Clinton warns against relying on it. In his CISO's guide to agentic AI, he argues that increased model intelligence enables more degrees of freedom and makes elaborate scaffolds with meticulous prompts obsolete. If your controls lean on those scaffolds, he says, they will be cut out of agents in future generations of internal applications, and you will be left without a control point. His broader advice is to design the security program for where the model will be in six months. A program built around what the model can do today will already be behind by the time it launches.